**Questions a platform team might ask about GL Reconciler**

*Why is the GL Reconciler template in anthropics/financial-services divided into tiers?*
The agent reads counterparty and custodian statements. Because outsiders author them, they may contain adversarial instructions. The tiered design is meant to keep such a payload from reaching a shell, a write tool or a firm system.

*What can come out of the worker that reads those statements?*
That worker, the `reader`, may return only JSON that is length-capped and schema-validated. The check is performed by `scripts/validate.py`.

*What has to be configured before deployment?*
Three environment variables: `ANTHROPIC_API_KEY`, `GL_MCP_URL` for a read-only general ledger MCP, and `SUBLEDGER_MCP_URL` for a read-only subledger MCP. With those exported, the team runs this from the `managed-agent-cookbooks/gl-reconciler` directory:

```bash
../../scripts/deploy-managed-agent.sh gl-reconciler
```

*How do verified breaks move on to another agent?*
A break is a mismatch between general ledger and subledger. To send verified ones to Month-End Closer, the orchestrator emits a `handoff_request` for `month-end-closer` in its final output. Either `scripts/orchestrate.py` or the team's own Temporal or Airflow worker routes that request as a new steering event, a message that directs a session.

*Which script covers which check?*
`scripts/validate.py` validates the JSON that the `reader` returns, while `scripts/orchestrate.py` shows the allowlist and payload-validation pattern for handoffs.